A .NET developer on Windows, with Git Bash installed, wants Claude Code to run her build scripts in PowerShell and never in Bash. She put a bare `Bash` deny rule in a settings file, and now Claude has neither shell.

On that setup, denying the whole Bash tool also turns off Claude Code's PowerShell tool. The fix for her goal is an environment variable:

```text
CLAUDE_CODE_USE_POWERSHELL_TOOL=1
```

She sets `CLAUDE_CODE_USE_POWERSHELL_TOOL` to `1` either in her environment or in the `env` block of a settings file. The PowerShell tool then stays on alongside her Bash deny rule, so she doesn't have to remove that rule. The same fix applies when Bash was removed with a `Bash(*)` deny rule or with `--disallowedTools Bash`.